**How to retire a setup token on a Helm install of an MCP tunnel (Claude Enterprise)**

A setup token is the credential that the MCP tunnel stack's setup component uses. Whoever holds it can add a certificate authority (CA) to the tunnel or revoke one, and that stays true until the token is revoked or expires. A running install has no use for it, so retire it as soon as setup passes.

1. **Delete the stored Secret.** If you stored a token for this install, remove it from the cluster. If your install has a different name, put that name where `mcp-tunnel` appears.

   ```bash
   kubectl -n mcp-tunnel delete secret tunnel-setup
   ```

   Docker Compose installs skip the Secret and this command.

2. **Leave `certificates.setupTokenSecret` alone.** Keep the install's value as it is. Later upgrades and syncs work even though the Secret is gone.

3. **Have the token revoked.** The `kubectl` command removes only the cluster's copy, and the token remains valid. Ask an Owner to revoke it under **Setup tokens** on the tunnel's page, unless that has already happened.

4. **Check the tunnel's CAs.** A CA that the token added survives the revocation. Print the CA fingerprints of the tunnel's installs, then ask the Owner to compare them with **Certificates** on the tunnel's page. If the stack connects through an HTTP forward proxy, don't expect that proxy's CA among them.

Repeat steps 3 and 4 once for each setup token. When no setup token was ever created for the tunnel, skip those two steps.